**Q: My understanding is that whatever my mod attaches when a prompt is submitted gets sent as a system message. Is that still right?**

That describes the older behavior. Claude Code 2.1.318 (November 4, 2026) changed how content that a mod attaches at `prompt.submit` is sent. It now stays in the user's turn rather than going out as a system message.

If you wrote your Claude Code mod on the assumption that its `prompt.submit` attachment would arrive as a system message, review it with the new placement in mind. On 2.1.318 the attached content is part of the same user turn as the submitted prompt. You can run `claude --version` to see which version you have installed.